Fatima's team uses Claude Platform on AWS. She has a colleague's snippet for editing an encryption key record, but it targets `api.anthropic.com` with a bearer token, whereas her environment holds AWS credentials.

On Claude Platform on AWS, Update External Key, which partially updates an external key config, has its own host and is signed with SigV4:

```bash
curl https://aws-external-anthropic.$AWS_REGION.api.aws/v1/organizations/external_keys/$EXTERNAL_KEY_ID \
    -H 'Content-Type: application/json' \
    -H 'anthropic-version: 2026-10-21' \
    --aws-sigv4 "aws:amz:$AWS_REGION:aws-external-anthropic" \
    --user "$AWS_ACCESS_KEY_ID:$AWS_SECRET_ACCESS_KEY" \
    -H "x-amz-security-token: $AWS_SESSION_TOKEN" \
    -H "anthropic-workspace-id: $ANTHROPIC_AWS_WORKSPACE_ID" \
    -d '{}'
```

The region appears in both the hostname and the `--aws-sigv4` value. Her access key ID and secret go in `--user`, the session token in `x-amz-security-token`, and the workspace ID in `anthropic-workspace-id`. She puts the fields that she wants to change into the JSON body, and anything omitted stays unchanged.